A ski resort runs a PHP lift-pass shop and a Ruby worker that writes snow reports with Claude. To be safe, both hand the client every secret in their shared settings. After an upgrade, neither starts.

The Anthropic PHP and Ruby SDK releases for API version `2026-10-21` accept at most one credential per client:

```php
$client = new Client(apiKey: $key, authToken: $token); // \InvalidArgumentException
```

```ruby
Anthropic::Client.new(api_key: api_key, auth_token: auth_token) # ArgumentError
```

For these calls, earlier PHP versions sent both values in separate headers, and earlier Ruby versions sent the key and ignored the token. Each app should now pass only the credential it wants sent. PHP's choices are `apiKey`, `authToken`, and `credentials`. Ruby's are `api_key:`, `auth_token:`, `credentials:`, and `config:`, and its platform clients keep their own rules.